**`WorktreeCreate` and `WorktreeRemove`**

`WorktreeCreate` is the Claude Code hook event that fires when a worktree is being created via `--worktree`, via `isolation: "worktree"`, or for a background session. A hook on this event replaces the default git behavior. `WorktreeRemove` is its counterpart and fires when a worktree is being removed, on the condition that a `WorktreeCreate` hook created that worktree.